**Maintainer's checklist for editing the Daily brief quickstart**

The CLAUDE.md file of the Daily brief quickstart (anthropics/claude-quickstarts, `managed-agents/daily-brief`) sets rules for changing this scheduled Claude Managed Agents deployment. They are grouped here by what is being edited.

**Any resource field.** When Claude is asked to set up or debug the project, it is directed to run `/claude-api` before anything else. The Managed Agents reference that this loads (deployments, memory stores, vaults, webhooks, permission policies) is the authority on field names, which are not to be guessed. Resource files carry comments written for a first-time reader, and those comments should be updated whenever a field changes.

**The run steps in `agent.md`.** Two prohibitions must survive every rewrite: the agent may not go hunting for tokens, and it may not record workarounds in `notes.md`.

**The tools in `agent.md`.** Leave `web_search` and `web_fetch` disabled. The allowlist in `environment.yaml` has no effect on them, because these two tools run outside the sandbox.

**The settings in `environment.yaml`.** Retain this line, since losing it produces `mcp_egress_blocked_error` when a run begins:

```yaml
allow_mcp_servers: true
```

**The Slack manifest.** README.md offers a "Create the Slack app" link that is a URL-encoded copy of `slack/manifest.yaml`. A change to the manifest needs a follow-up in the README: run the one-liner found in the HTML comment above the link, then paste the regenerated link in place of the old one.